Someone who is not a licensed attorney, solicitor, barrister or other authorised legal professional is told to take a draft AI policy to their attorney contact before using any part of it. The stated reason is that the document is a starting draft for that attorney's review rather than a policy ready for adoption. This extra line appears under the header whenever the practice profile's `## Who's using this` heading gives the Role as Non-lawyer. It is a requirement of policy-starter, a skill in the ai-governance-legal plugin from Anthropic's claude-for-legal repository.